**Fixed values and configurable parts in Canopy, compared**

The Canopy build plan, found at `prompts/canopy/BUILD_PLAN.md` in Anthropic's archived repository anthropics/riv2025-long-horizon-coding-agent-demo, describes a JIRA-like project management app. Some of its data draws on closed lists of values, while other parts are left to each project.

| Closed list | Allowed values |
|---|---|
| Column `statusCategory` | todo, in_progress, done |
| Board `swimlaneBy` | none, assignee, epic, priority |
| User `role` | admin, member, viewer |
| Custom field `type` | text, number, date, select, multiselect, user |

Four enums are located in `common.ts`: `IssueType`, `Priority`, `SprintStatus` and `StatusCategory`. The entity schemas for issues, sprints, boards and comments are Zod definitions under `shared/src/schemas/`, in `issue.ts`, `sprint.ts`, `board.ts` and `comment.ts`.

Boards show the configurable side. A project can hold more than one, and "Board" is only the default name. Column names such as "To Do" or "In Progress" are free strings, and each column carries its own sort order, an optional header color and an optional `wipLimit` that caps work in progress. A board may also narrow its contents with `filterQuery`, an optional JQL-like filter. However a column is named, it still maps to one of the three status categories.

Custom fields follow the same pattern. Each belongs to a project and has a free name, but its type must be one of the six listed above. The select and multiselect types take their choices from an `options` array of strings.